Claude in Microsoft Foundry, when the deployment is hosted on Anthropic, needs an organization link before user profile IDs can be used. What gets linked is the organization that holds your Foundry resource. Send two values to your Anthropic account team: the Foundry resource's Azure tenant ID, and the ID of the organization that creates your user profiles. After that, wait for the team to confirm the link.